**`_send_reset_email` in the sample auth_system.py**

`_send_reset_email` is a method in the sample `auth_system.py` shown in the appendix of Anthropic's guide "Scaling agentic coding across your organization". It accepts an email address and a reset token, but it sends nothing, because its body is only `pass`. A comment marks the method as a placeholder and says that actual email sending is to be implemented in production.

```python
def _send_reset_email(self, email: str, reset_token: str):
    """Send password reset email"""
    # In production, implement actual email sending
    # For now, this is a placeholder
    pass
```